Checking the stop reason comes before parsing in any Claude API code that uses structured outputs, the feature that makes responses follow a JSON schema. The stop reason says why the response ended, and two causes can end it early: a refusal, or reaching the token limit. Either one can leave the code without the complete JSON it asked for. When the response is streamed, the stop reason is found in the `message_delta` event.